The browser sign-in flow of Claude Desktop on 3P (third-party) with Microsoft Foundry is selected by setting `inferenceFoundryAuthFlow` to `browser`. It needs a redirect URI on the Entra ID app registration. Under **Authentication**, select **Add a platform → Mobile and desktop applications** and add:

```
http://127.0.0.1/callback
```

Enter the literal address `127.0.0.1`, not `localhost`. Entra ID matches the scheme, host and path exactly and ignores only the port.